A Claude API Workspace can carry labels that its users define, each one a string key paired with a string value. A key such as `team` is acceptable, but a key such as `anthropic-team` is not, because keys starting with `anthropic` aren't permitted. These pairs live in the `tags` field, which the beta Create Workspace endpoint takes as an optional body parameter and returns in the `BetaWorkspace` object.

```json
{
  "name": "Search staging",
  "tags": { "team": "search" }
}
```